Forecasting the input cost of a tool-heavy Claude API request by hand means adding prompt text, tool names, descriptions and schemas, and the model's tool use system prompt count. That last number may be unavailable, since Anthropic's table of tool use system prompt tokens does not list every model. An estimate that covers the request with its tools, and that works for unlisted models as well, comes from token counting.